A dashboard for a car-maintenance helpline counts one Claude request per customer question. The engineer knows that some questions were declined and resent to backup models, and she wants each of those tries to appear in her logs. Her timer around the top-level call records only one entry.

The resending is done by client-side fallback, a beta Claude SDK middleware that retries a refused request on a list of fallback models. An SDK middleware is code registered on the client that handles requests as they go out, and the order of registration decides what it observes.

She should write her logger as an SDK middleware and register it after the fallback middleware. Middleware registered in that position sees every request, which covers the original attempt and each retry. To cross-check the log, she can read `model` and the `fallback` blocks in the response, which show which models ran.